**Set `context_management` with the compact edit on my Claude request in Rust. Is that the whole setup for compaction?**

That is half of it. Compaction is a beta feature of the Claude API, and in the Rust SDK (the `anthropic` crate) setting a beta field doesn't add the matching beta header. The request needs both the `add_beta("compact-2026-01-12")` call and the `BetaCompact20260112Edit` edit:

```rust
use anthropic::types::beta::messages::{
    BetaCompact20260112Edit, BetaContextManagementConfig, BetaMessageParam, MessageCreateParams,
};

let params = MessageCreateParams::new("claude-opus-5-6", [BetaMessageParam::user("Plan my week")], 16000)
    .add_beta("compact-2026-01-12")
    .context_management(BetaContextManagementConfig::new().add_edit(BetaCompact20260112Edit::new()));
let message = client.beta().messages().create(&params).await?;
```

Watch the import. The beta `MessageCreateParams` has no `Beta` prefix, so take it from `anthropic::types::beta::messages`, not `types::messages`. The request goes through `client.beta().messages()`.